Enabling thinking titles on the Claude Messages API takes three steps. The request has to stream, its `thinking.display` has to be `"titles"`, and it has to send the `thinking-display-titles-2026-12-01` beta. The result is a series of short status lines that describe Claude's current work while it thinks. When a request can't get titles, for instance because it isn't streamed, the API handles the `"titles"` value as though it were `"omitted"`. Leaving out the beta header has a different outcome, a 400 error.